# Code review: a card number in an MCP elicitation form

**Context:** a Model Context Protocol (MCP) travel server, protocol version `2026-07-28`, uses elicitation to ask the user for input while it processes a booking. The change under review adds a payment field to the request's parameters.

```json
{
  "mode": "form",
  "message": "Confirm your booking and enter your card.",
  "requestedSchema": {
    "type": "object",
    "properties": {
      "confirmBooking": { "type": "boolean" },
      "cardNumber": { "type": "string" }
    },
    "required": ["confirmBooking", "cardNumber"]
  }
}
```

**Blocking: remove `cardNumber`.** In form mode the client collects the values and returns them to the server. Servers must not use that mode for sensitive information, a category that includes payment credentials along with passwords, API keys and access tokens. The `confirmBooking` field can stay in the form.

**Requested change: move payment to URL mode.** In URL mode the server provides a URL for the user to open, and the interaction happens out of band. The card details then never travel through the client and never enter the LLM context. The server may use URL mode only if the client declared it, as in `{ "form": {}, "url": {} }`.

**What the user will see.** The client presents the complete URL and asks for explicit consent before opening it. No automatic fetch takes place, so the server can't count on the URL being visited merely because it was sent.

**What the client will know.** Only one thing reaches the client: whether the user consented. Whatever happens afterward stays between the user and the target site, so the server code should not expect payment details to arrive from the client.